**How do I see which Claude chats I've shared, and stop sharing one?**

I sent a few links around last month and want to tidy up. I also archived some chats and can't find them in the redesigned layout.

**Answer:** Both lists are in Library, the sidebar area for chats and artifacts in Claude's new look (beta, on the web and Claude Desktop, for Free, Pro, Max, and Ultra plans). Shared chats are at Library > Anyone > Shared by you. To unshare a chat, or to share one, use Share in the upper right corner or the "···" next to the chat's title. Archived chats, if you have any, appear at Library > filter icon > Status > Archived.